**I've got my MCP App receiving results and calling tools. Can it also tell the model what the user did in the UI, or open a link?**

Yes to both. The `App` class in `@modelcontextprotocol/ext-apps`, which your TypeScript UI uses to communicate with the host application, goes beyond the three basics of `connect()`, `ontoolresult` and `callServerTool()`. It has additional methods in three areas:

- Logging.
- Opening URLs.
- Updating the model's context with structured data from your app.

The last one fits your first need, since it is the way for data from the UI to reach the model's context. For the exact method names and signatures, use the MCP Apps API reference at https://apps.extensions.modelcontextprotocol.io/api/.